**Q: A coworker mentioned something called "Daily brief" from Anthropic. I'm new to their example projects, so what is it and where do I find it?**

Daily brief is a quickstart, meaning a runnable example project, in the `managed-agents` folder of Anthropic's GitHub repository anthropics/claude-quickstarts. The project is an agent that briefs you every weekday morning. It reads your Slack channels and your GitHub pull requests, works out which items you would act on today, and posts one short brief to a Slack channel. Like the other projects in that folder, it is built on Claude Managed Agents, which are agents that Anthropic runs for you with server-side sessions and sandboxed tools. Its README lives at `managed-agents/daily-brief/README.md`.